**Q: We've only hooked up Slack and Gong so far. We have years of calls and threads in there, so I assume Brand Voice discovery can work from those alone?**

It can't. With zero document platforms connected, the Brand Voice plugin's discover-brand skill tells Claude to stop and ask the user to connect at least one before running discovery. The document storage platforms it names are Google Drive, SharePoint, Notion, Confluence and Box. The skill's reasoning is that brand guidelines and style guides almost always live on one of those five, whereas Gong, Granola and Slack transcripts are valuable supplements that are unlikely to contain formal brand documents.